On GitHub Actions, by default, the Claude API accepts an identity token a single time. That limit breaks one authentication setup for the `anthropics/anthropic` Terraform provider (beta), because an apply needs two connections. The second succeeds when an access token was saved from the first, and a Workload Identity Federation profile, chosen through `ANTHROPIC_PROFILE`, does that saving. The setup that fails under this limit uses `ANTHROPIC_FEDERATION_RULE_ID` and the related federation environment variables in the profile's place.